A warehouse shift supervisor asks the IT desk a pointed question before using the company's new link between Claude and Workday: if he asks about his team, will an assistant pull up records of people across the whole company?

The Sana from Workday connector for Claude is described as working within each person's own view. It lets Sana, and any other agents that have been enabled, use the worker and organization information that the person making the request is allowed to see. From that information the agents can then complete supported actions in Workday. For the supervisor, this means the agents draw on the information he is permitted to see, and the actions they carry out are the supported ones.